**New to this. Our internal network uses a block that isn't in the usual private ranges, and the MCP tunnel proxy on Claude Platform refuses our server there. Which knob lets it through?**

The setting is `upstream.allowed_ips` in `config/mcp-proxy.yaml`. MCP tunnels on Claude Platform are in research preview, and the proxy by default dials only the RFC1918 private ranges. For a legitimate upstream MCP server outside them, add the narrowest CIDR (address range) that covers its IP.

Watch one side effect: once `allowed_ips` is set, it takes the place of the RFC1918 default and does not extend it. So the same list must also name whichever of `10.0.0.0/8`, `172.16.0.0/12` or `192.168.0.0/16` your other upstream MCP servers sit in.